# Review Checklist: Speedups That Need a Quality Check in Claude API Agents

Several latency changes to a Claude API agent alter what the model reads or which model does the work. A reviewer should ask for eval results, meaning scores on a fixed set of test tasks, alongside the timings.

**Packing items into one request.** When a job's finish time matters, packing items where the task allows and running independent tasks concurrently both shorten it, up to the bound that rate limits impose.
- Ask for quality per item, because the model's input has changed.

**Larger tool responses.** Bigger pages, or a tool that takes several IDs in one call, let a heavy task complete in fewer model calls.
- Ask how many input tokens were added and how quickly the context now grows. The saving in calls has to be balanced against both.

**Compaction.** In a long session, the model writes a server-side summary that replaces older turns. Writing it is a generation, so some request spends time on it.
- Ask which turn waits for the summary, since that is the main latency lever.
- Ask for a recall check, because the model now sees the summary in place of the original turns.

**Subagent settings.** A subagent is a separate request that handles one independent piece of a task. Its model and effort are chosen separately from the main agent's and matched to the subtask.
- Ask for seconds, quality and cost across the whole task. Numbers for the subagent alone don't settle the choice.